A platform lead on a Claude Enterprise plan has written permission rules that deny Claude Code certain actions. She learns that developers can install add-on code that hooks into permission requests, and she asks whether one of those add-ons could simply undo her rules.

Those add-ons are Claude Code mods, small TypeScript functions that run before, after, or instead of actions like asking for permission. For her setup, Anthropic includes a built-in mod called sec-default. It loads first on Team and Enterprise plans, and on any machine with managed settings. Anthropic says sec-default is designed to stop mods that users install from doing risky things, and names overriding permission deny rules as an example. Her Enterprise plan meets the condition, so sec-default loads ahead of her developers' mods. Mods remain unsandboxed, however, and Anthropic still advises installing them only from sources you trust.